Status codes 403 and 404 from the Claude Compliance API both leave open whether a project in the new projects experience still exists. A 403 carrying the error code `organization_compliance_restricted`, or a 403 with no error code at all, can arrive after an earlier call already deleted the project. A 404 errs the other way: the API does not return every project of this kind, so the project and its files may remain.